**When does automatic compaction start earning its keep? I have quick jobs and marathon jobs on the same Claude agent.**

Expect the benefit on the marathon jobs. Automatic compaction on the Claude API works with a threshold, and it stops a long agent loop from carrying its whole history forward. A session that never grows long has little for it to do.

Anthropic's measurement shows the split. On an earlier model without preserved thinking, an issue-triage agent ran a 20-issue job and a longer variant with 2.6 times the tokens. Compaction saved little or nothing on the 20-issue run and cut the cost of the long run by 32%. Because compaction interacts with the prompt cache, judge it by its net effect on cost for each kind of job.